**Where a tunnel's private key can escape**

A private key can leak by itself or inside whatever stores it. For a Claude Enterprise MCP tunnel, two keys matter here: the certificate authority (CA) key and the server certificate key. If either could have been exposed, start the compromise response, which shuts down and replaces the tunnel. Do the same when the exposed item is one of the places able to contain such a key, namely the `data/` directory or the `mcp-tunnel` Secret.